Product designer Aaron is sketching a picker where users choose ready-made workflows supplied by connected servers. His first mockup shows only a title and an "Enable" button, and he asks what else belongs on the screen.

SEP-2640, the Model Context Protocol (MCP) Skills Extension (created 2026-04-23, status Final), gives guidance for hosts, the applications that load skills. A skill here is a directory with a `SKILL.md` of workflow instructions, delivered as MCP resources.

Two items are recommended at SHOULD level. When presenting a skill, the host SHOULD indicate which server it originates from, so the picker needs a server label beside each entry. The host SHOULD also let users inspect a skill's content before it is loaded into model context, which calls for a preview. A third item is optional: the host MAY gate loading behind user approval, granted either per skill or per server.